**Does cache diagnostics always pinpoint the edit, however long the chat history gets? I assumed it diffs the whole thing.**

No, it has a comparison horizon. In a very long conversation where the only change sits deep in the `messages` list, Claude API cache diagnostics might return a `cache_miss_reason` of type `unavailable` instead of a precise divergence location. The request itself is still processed normally.

Note that `unavailable` has other causes. It also appears when `model`, `system` and `tools` match but another prompt-affecting parameter differs: `tool_choice`, `thinking`, `context_management`, `output_config`, `output_format`, or the set of active `anthropic-beta` headers. Since no comparison was produced, don't interpret it against `usage.cache_read_input_tokens`. If it persists, fall back to manual prompt caching troubleshooting checks.